When a sandboxed process in the Anthropic Sandbox Runtime connects to a host that no rule settles, the default outcome is denial. An application that wants to decide these cases itself, for example by asking the user, passes a function taking `{ host, port }` as the second argument of `SandboxManager.initialize`. It is consulted only after `network.deniedDomains`, `network.allowedDomains` and any per-command allow list have left the destination undecided, and `network.strictAllowlist` prevents it from being consulted at all. This function is the ask callback, typed `SandboxAskCallback`.

```typescript
await SandboxManager.initialize(config, async ({ host, port }) =>
  (await userApproves(host, port)) ? true : false,
)
```